`medium` is the effort level to begin with when tuning an application for Claude Opus 5.6. Effort is set through `output_config.effort` in the Messages API, and a given level does not produce the same amount of thinking on every Claude model. For that reason, try several levels on the application's own tasks and compare three things: quality, cost, and latency.